A product manager at a manufacturer works in a Slack channel that engineering and marketing share, each from its own workspace in the company's Enterprise Grid. He asks Claude to summarize a discussion there and receives an unfamiliar message:

> None of the Slack workspaces this channel is shared with is set up for Claude Tag yet. A workspace admin can set one up here.

This is the shared-channel form of Claude Tag's not-set-up reply. Claude sends it in a channel shared across workspaces in a Slack Enterprise Grid when not one of the sharing workspaces has been paired with a Claude organization on a Team or Enterprise plan. He needs a workspace admin to run the pairing flow, which starts with `@Claude connect`. The admin should send that command in a channel with no guests that belongs to a single workspace, rather than in the shared channel.